**Q: How closely must two sources match in the Claude for Financial Advisors alts-brief skill, and what if they don't?**

A: At the same as-of date, the skill requires commitment and called-to-date to agree exactly and NAV to agree to rounding. Facts with no as-of date of their own, such as a lockup end or a capital call's due date, must also agree. Any disagreement beyond that is a genuine conflict. Claude is told to pick neither figure and to ask the advisor which is right as a blocking question before the brief is finalized. It is never placed among the "For the advisor" questions that the brief is written around. A brief written before the advisor answers says it is a draft, with the conflict open.